A developer prototyping a board-game rules assistant keeps scrolling through long terminal output, hunting for one model's entry. The `ant` CLI for the Claude API includes an interactive explorer for large responses. It is a TUI (a text-based interface inside the terminal) that lets you fold sections and search.

The controls are few. Arrow keys expand and collapse nodes, `/` starts a search, and `q` exits. List and retrieve commands open the explorer by default when connected to a terminal, and `--format explore` requests it explicitly:

```bash
ant models list --format explore
```

Once it opens, the developer can press `/` to look for the model, expand only the relevant node with the arrow keys, and leave with `q`.